`/claude-api migrate` changes model IDs only after it has classified each file as a caller, a model definer, or an opaque string reference. This `claude-api` Agent Skill subcommand then swaps IDs across all supported languages, typed SDK constants included:

```text
Model.CLAUDE_OPUS_4_8 → Model.CLAUDE_OPUS_5_5
```

It also detects cloud platforms. Platform-specific ID formats, such as the `anthropic.` prefix on Amazon Bedrock, are preserved, and changes for features unavailable on partner-operated platforms are skipped.